Swapping the model ID from `claude-opus-5` to `claude-opus-5-6` in a Messages API request that names no level drops it one step, from `high` to `medium`; earlier Opus models also defaulted one level higher. Coming from Claude Opus 5.5, the default stays at `medium`, yet the same level yields a different amount of thinking on Claude Opus 5.6. In both migrations, the setting to test again on your own tasks is the effort parameter, `output_config.effort`.